Anthropic's directory examines a submitted plugin's `plugin.json`, README, license, and the rest of its folder. To find formatting and structure mistakes before opening the developer portal, a developer can do a first pass in the terminal. A clean result there is not the full check, since the portal's **Validate** step tests more. From the folder that contains the plugin folder, the command is:

```
claude plugin validate ./<plugin-folder>
```